**Under `permission_policy: { type: 'auto' }` in Claude Managed Agents, one tool call sat waiting for me, while another got rejected instantly and the agent moved on. Why the different treatment?**

The two calls received different evaluations from the server. With the `auto` policy, the server tries to decide for itself. When it reaches no determination, the call can evaluate to `ask`: the tool-use event carries `evaluated_permission === 'ask'`, and the call waits until your client sends a `user.tool_confirmation` event. Your second call was denied outright, which shows up as `evaluated_permission === 'deny'`. Nothing waits in that case. The agent receives an error tool result, and the session keeps running. Don't try to answer the denied call, because a confirmation sent for it returns a 400.